A configuration file that maps each platform to a model ID needs special entries only for Amazon Bedrock when the target is Claude Opus 4.7. Amazon Bedrock expects `anthropic.claude-opus-4-7`, and Amazon Bedrock (bedrock-runtime) expects `global.anthropic.claude-opus-4-7`. Every other platform that offers the model shares the plain string `claude-opus-4-7`. Those platforms are the Claude API, both the Google managed and Anthropic managed versions of Claude Models on Google Cloud, Microsoft Foundry, and Claude Platform on AWS.